Effective routing is one of the things that make customers happier with support, so a team routing tickets with Claude can watch overall customer happiness as a sign of how the system is doing. A result of 90 percent or above is the aim, while top-performing support operations often reach 95 percent or more. These figures are customer satisfaction (CSAT) scores, often collected through surveys that follow a support interaction.